**Q: On Claude Platform on AWS, if my KMS key policy is wrong, when do I find out? I'm worried the attach will look fine and things will break later.**

You find out on the attach request itself. When you pass a key as `external_key_id` (on this platform, the AWS KMS key's ARN) to Update Workspace, `POST /v1/organizations/workspaces/{workspace_id}`, Claude Platform on AWS validates the key against that Workspace at the moment of attachment. A key-policy problem comes back as an error on that update.

Check `error.details.error_code` in the response body. The endpoint's codes include `external_key_validation_failed` and `external_key_validation_timed_out`, both with HTTP status 400. Attaching a key also requires that customer-managed encryption keys (CMEK) be enabled for your organization.